Marco teaches an online cooking class and has hired a developer to build a Zoom app that puts him on the left of the screen and a guest chef on the right. His question is who decides the arrangement, and how every student ends up looking at the same one.

The immersive-mode example in the Zoom plugin (a partner-built plugin in anthropics/knowledge-work-plugins) answers with a single owner: the host controls the layout. Immersive mode is the Zoom Layers API view in which an app takes over the meeting's video area and places each participant's feed itself. To keep everyone in step, the example uses Socket.io to broadcast layout changes. The host's copy of the app sends the new arrangement through the app's own backend, and every participant's copy receives it and redraws. For Marco's developer, that means the app needs a backend that relays the host's layout messages.